A product analyst at a small software company asked Claude to redo a customer cancellation analysis she finished last quarter. The headline figure matches hers, and she is tempted to stop there.

Claude Academy's Claude 101 course suggests a fuller review. In the delegation diligence loop, its method of testing AI on an analysis you already completed, you evaluate the attempt with three questions:

- What did the AI produce?
- How did it approach the task?
- How did it communicate its findings?

The analyst has covered only part of the first. She goes on to compare the rest of the output with her own results, then looks at the route Claude took to get there, and finally reads how the findings were presented. Any gaps she identifies under the three questions go into a refined request, which she tests again on the same data.